Someone types a question into a chat window and sees nothing for a while, although the total response time is acceptable. That complaint concerns perceived wait, and the Claude API levers for it act on what the user sees or hears meanwhile: stream the response, show a status line, use the thinking display, play a holding phrase in a spoken interface, or skip thinking up front. The actual duration changes less than the feeling of it, and the first text can arrive later under some display settings.